**Session (Claude Code)**

A session in Claude Code is a conversation tied to your current directory. Each session has its own independent context window, so it doesn't share that window with other sessions. Claude Code stores the transcript of every session on disk, under this directory:

```
~/.claude/projects/
```